"How much pipeline did that spend create?" The sales director asks Owen this after every campaign review, and his slides, built only from ad-platform exports, stop at clicks and conversions.

Connecting HubSpot to Claude Cowork closes that gap. For an ad performance recap, the HubSpot connector pulls campaign performance and attribution, so the recap ties spend to pipeline. Two other connectors are suggested for the same workflow. Google Drive is one. BigQuery is the other, and it is optional: it lets Cowork query ad-platform and GA4 data from the company's warehouse instead of relying on pulled exports.

Owen goes to Customize → Connectors in Cowork and connects HubSpot and Google Drive. Because his company already keeps ad data in a warehouse, he adds BigQuery too. He controls the permissions and access that Cowork gets.